The working chronology template in the chronology skill of Anthropic's claude-for-legal litigation-legal plugin has five parts below its header. The Timeline is a table:

```markdown
| Date | Event | Tag | 🔒 | Sources |
|---|---|---|---|---|
| [YYYY-MM-DD] | [what happened, one sentence] | 🔴/🟡/⚪ | [blank / 🔒-flag / 🔒-review] | [file paths or Bates] |
```

Key events follows, limited to 🔴 entries, each with a "Theory tie" line explaining why it matters. A Gaps section, a marker-discipline legend and a version record complete the document.